**Error behavior of a single-shot `query()`**

A single-shot `query()` in the Claude Agent SDK first yields an error result and then throws (in Python, raises). For that reason the message loop belongs inside try/catch in TypeScript or try/except in Python. If the failure was an error result, the loop has already captured the session ID by the time the exception arrives. Connection or process failures differ: they yield no result message.

```python
session_id = None
try:
    async for message in query(
        prompt="List the Python files under src/",
        options=ClaudeAgentOptions(session_store=store),
    ):
        if isinstance(message, ResultMessage):
            session_id = message.session_id
except Exception as error:
    print(f"Session ended with an error: {error}")
```